The SpotDraft plugin extends Claude's reach beyond individual contracts in a connected SpotDraft workspace. Its Claude marketplace listing says Claude can query legal intake requests and tasks. The same listing says Claude can run analytics queries against the user's contract data, and it gives reporting as the purpose of those queries.